# Glossary: response classes and retired names in `anthropic` Python SDK 1.x

**`.with_raw_response`**: An accessor placed before an SDK method, as in `client.messages.with_raw_response.create(...)`. It hands back a response object with HTTP details such as headers and status, and the parsed result is obtained from that object.

**`LegacyAPIResponse`**: The class that `.with_raw_response` returned in the 0.x releases, on synchronous and asynchronous clients alike. Version 1.x no longer returns it from that accessor.

**`APIResponse` and `AsyncAPIResponse`**: The sync and async classes that `.with_raw_response` returns in 1.x. They are the classes `.with_streaming_response` was already returning, so code written against that accessor upgrades without edits.

**Direct body helpers**: `r.json()`, `r.iter_bytes()`, `r.iter_text()` and `r.iter_lines()`, which 1.x exposes on the raw response itself. An async client writes `await r.json()` and loops with `async for chunk in r.iter_bytes():`. In 0.x these were reachable only by way of `r.http_response`, for example `r.http_response.json()`. That route is still valid and can stay as written.

**Plain attributes**: `.headers`, `.status_code`, `.url`, `.request_id`, `.retries_taken`, `.http_response` and `.elapsed`. The upgrade leaves all seven alone, and none of them takes `await`, even on `AsyncAPIResponse`. Reading the body on an async client does take it, as in `await raw.text()`.

**Text Completions**: The older prompt-string API at `/v1/complete`, called through `client.completions.create()`. SDK 1.x removes that method together with the `Completion` types, and the removal covers `AnthropicBedrock` too.

**`HUMAN_PROMPT` and `AI_PROMPT`**: Constants in the `anthropic` package that marked turns inside a Text Completions prompt string. Both are absent from 1.x.

**Messages API**: The interface behind `client.messages.create()`, which is where every former `client.completions.create()` call has to go.